An investment committee secretary receives a peer comparison whose math is correct but which members keep questioning anyway. Beyond formula errors, the comps-analysis skill in Anthropic's financial-services repository lists mistakes of documentation and scope. Hard-coded inputs should not lack cell comments citing the source or explaining the assumption, a point the skill puts in bold. Hyperlinks to SEC filings or data sources should not be missing when they are available. The sheet should not carry too many metrics without clear purpose, and it should not include non-comparable companies with different business models. Outdated data should not be used without disclosure. The secretary can return the file with these five points, asking the author to add comments and links, trim columns, drop mismatched peers and flag stale figures.